**`content` and `incomplete_content` side by side**

`content` and `incomplete_content` divide the output of a response that stops at `max_tokens` or the server timeout under Resumable Messages, a Claude API beta.

| Field | Holds | Empty when |
| --- | --- | --- |
| `content` | Complete blocks | No block completed |
| `incomplete_content` | The incomplete block, from its start | The stop falls between blocks, or inside a `redacted_thinking` block |

Either list can be empty, so a client shouldn't assume that a first item exists in one of them.